# Reference: The Ten Tools of the Vibe AI Plugin for Claude

The Claude marketplace lists a plugin called Vibe AI, which brings transcripts, summaries, action items and memos from a user's Vibe Bot and Vibe Dot meetings into Claude. It provides ten tools, and each tool name begins with one of three verbs.

| Verb | Count | Tools |
|---|---|---|
| get | 4 | `get_meeting`, `get_meeting_outline`, `get_memo`, `get_summary` |
| list | 3 | `list_meetings`, `list_memos`, `list_summaries` |
| search | 3 | `search_meeting_transcript`, `search_meetings`, `search_memos` |

The same ten names can be sorted by the noun that they contain.

- **Meetings:** Five names refer to meetings. They are `get_meeting`, `get_meeting_outline`, `list_meetings`, `search_meeting_transcript` and `search_meetings`.
- **Memos:** Three names refer to memos, one for each verb. They are `get_memo`, `list_memos` and `search_memos`.
- **Summaries:** Two names refer to summaries. They are `get_summary` and `list_summaries`.

## Tasks described in the listing

Alongside the tool names, the marketplace listing describes what users of the Vibe AI plugin can do:

1. They can search transcripts across meetings.
2. For any meeting, they can get both the summary and the outline.
3. They can find action items and learn who owns each one.
4. Memos that they captured on the go can be looked up.

Transcripts, summaries, outlines and memos each appear in at least one tool name. Action items are part of the listing's description, although none of the ten names contains those words.